Why did October's Claude cost for the "Route planning" project drop between two exports? An analyst at a bike-courier startup needs to tell finance whether the company spent less or the money landed elsewhere.

The organization's total answers that. With the Usage and Cost Analytics API's reports by project and project tag (beta, header `analytics-usage-cost-2026-08-24`), compare the total from both exports. If the total changed along with the rows, usage and cost were updated later under the API's data freshness rules. If the total is the same, consider a move: some usage from before December 15, 2026 (UTC) can change projects, and a move leaves the organization's total unchanged. To get a fresh total, send the same request with its group-by values left out. Either kind of change is expected, since no fixed date makes a month final.